**Duplicating a slide safely**

Editing the chart on a duplicated slide can alter the chart on the original too. Anthropic's pptx skill warns that a duplicate points at the same chart, SmartArt and embedded-object parts as the slide it came from; those parts are not cloned. A second hazard is losing the input deck, which is overwritten in place when the duplication script runs on a `.pptx` without `-o`. Copying slide XML manually is ruled out, because a new slide needs registrations that the script handles. The form that preserves the input is `add_slide.py deck.pptx slide2.xml -o out.pptx`.